Partway through a cached Claude API conversation, an application may need new instructions or a different effort level. Editing the system prompt or altering top-level `effort` would invalidate the prompt cache. Sending the change inside a message avoids that, provided the chosen Claude model supports it, which needs confirming per model. For instructions, the feature is the mid-conversation system message. For effort, it is per-message effort, a beta feature.